**What counts as "before" a breakpoint in Claude prompt caching**

Prompt caching in the Claude API stores the work for everything that comes ahead of a marked block, called a cache breakpoint, so placing one well depends on knowing what comes ahead of what. Claude handles tool definitions at the start, moves on to the system prompt, and reaches the messages last. A breakpoint inside a message therefore has both the tools and the system prompt in front of it. This tools, system prompt, messages sequence is Claude's cache ordering.